An analytics-pipeline agent mishandles its reviewer's guidance in two ways. It dismisses warnings once its own test passes, and it drops data it already retrieved whenever the reviewer disagrees.

Anthropic's suggested advice-handling prompt for the Claude advisor tool (beta, type `advisor_20260301`, header `advisor-tool-2026-03-01`) addresses both. Placed directly after the block on call timing in the system prompt, it has the executor model give the advisor model's guidance serious weight. The executor adapts when a step fails empirically or when primary-source evidence contradicts a specific claim. A passing self-test does not count as evidence that the advice is wrong.

When retrieved data and advice conflict, the executor avoids switching silently and raises the conflict in one more advisor call:

```text
I found X, you suggest Y, which constraint breaks the tie?
```

That reconcile call is cheaper than committing to the wrong branch.